**Enumerating memory versions in a Bedrock memory store from Go**

Memory versions are listed at the level of the store: the path `GET /v1/memory_stores/{memory_store_id}/memory_versions` contains the store's ID and no memory ID. In anthropic-sdk-go the response is a cursor page, `*pagination.PageCursor[anthropic.BetaManagedAgentsBedrockMemoryVersion]`. For a Bedrock memory store, the Go method that produces it is the beta call `client.Beta.Bedrock.MemoryStores.MemoryVersions.List`, which receives `memoryStoreID` after `ctx` and an `anthropic.BetaBedrockMemoryStoreMemoryVersionListParams` as its final argument.

```go
// params is an anthropic.BetaBedrockMemoryStoreMemoryVersionListParams
page, err := client.Beta.Bedrock.MemoryStores.MemoryVersions.List(ctx, memoryStoreID, params)
```